**Q: Claude for Government Compliance API: do I have to give it a start time on every request?**

You don't have to anymore. Claude for Government release 2026.11.19.1 changed the Compliance API so that a request no longer needs a lower time bound, meaning the earliest point in time that the request covers. A request without a lower bound covers the 30 days that the API serves. Omitting the bound doesn't reach further back than that window. If your script sets a start time only because the Compliance API used to require one, you can drop it and get the full 30 days.